**Is any old temp folder fine as `download_dir`?** *First time running a Claude browser agent, and I just picked whatever was writable.*

Use a dedicated directory that you prepare yourself. For the browser toolset in Anthropic's Python and TypeScript SDKs (beta), the directory you pass as `download_dir` (TypeScript: `downloadDir`) should meet three requirements:

- You create it, with mode `0700`.
- It is mounted `noexec,nosuid,nodev`.
- Other tools that Claude can call can't reach it. If your agent also has a shell or a file tool, keep this directory out of their reach.

It also has to stay separate from your upload roots, the directories that uploads come from. The file policy raises a configuration error when the download directory is an upload root, is inside one, or contains one, though that check can miss a symlink.